**Five mistaken assumptions about EFS on Agent Platform**

Enterprise Frontier Safeguards (EFS) is a beta feature on Google Cloud's Agent Platform that keeps encrypted copies of covered prompts and responses in your project's Cloud Storage buckets. Each claim below sounds plausible and is wrong.

**"Every Claude call from our project is covered."** Coverage extends only to the endpoints and models named in the setup guide that your Anthropic account team provides. Batch prediction jobs aren't covered. For supported models and enrollment steps, consult Google's EFS documentation.

**"The bucket is set, so EFS is writing to it."** Naming a bucket through the data controls API (beta) isn't enough. EFS starts using it only once you opt your project in, as the setup guide describes.

**"A BAA makes PHI acceptable."** Traffic that includes protected health information (PHI) must stay off EFS even when you hold a Business Associate Agreement (BAA) with your cloud provider. A BAA with Anthropic doesn't help either: a company that has one can't currently get EFS on this platform.

**"Access Transparency applies to this traffic."** Requests to Claude Models on Google Cloud (Google managed) fall outside Access Transparency.

**"We can extend EFS to our customers with the standard setup."** A business that wants to offer EFS to its own customers uses a different procedure, the Google Cloud setup steps for platforms.